A developer builds a dashboard for a real-estate listing agent, with a panel showing what guidance the stronger model gave during a run. The panel was written for the Messages API and scans responses for `advisor_tool_result` blocks. After the agent moves to Claude Managed Agents, it stays empty.

The advisor, a beta feature, is a higher-intelligence model that the working model consults partway through a task. Where its advice appears depends on the product. The Messages API returns it as `advisor_tool_result` blocks in the response. Claude Managed Agents delivers it as thread events on the session's event stream.

The panel therefore has to read the session's event stream and pick up the thread events. The developer should also confirm that the agent's `multiagent` block contains `"advisor": {"type": "enabled", "model": ...}`, which is what lets the session's primary thread consult that model mid-turn.